**How Skills Reach Users: Individual, Organizational and Cross-Platform Distribution**

A skill is a folder of instructions that teaches Claude a workflow. Anthropic's "The Complete Guide to Building Skills for Claude" describes the distribution model for skills as it stood in January 2026, covering individual users, whole organizations and other AI platforms.

*Individual users.* One person obtains a skill by downloading its folder and zipping it if needed. The user then uploads it to Claude.ai through Settings > Capabilities > Skills. Someone working in Claude Code can instead place the folder in the Claude Code skills directory.

*Organizations.* Organization-level skills shipped on December 18, 2025. They let an admin deploy a skill across an entire workspace, and they come with automatic updates and centralized management.

*Other platforms.* Anthropic published Agent Skills as an open standard. Its stated reasoning draws a parallel with MCP, which connectors use to give Claude access to outside services: Anthropic believes that skills, like MCP, should be portable across tools and platforms. In the guide's words, "the same skill should work whether you're using Claude or other AI platforms."

Portability comes with a qualification. Some skills are designed to take full advantage of what one specific platform can do, and the author of such a skill can record this in the skill's compatibility field.

Anthropic also reported in the guide that it had been collaborating on the standard with members of the ecosystem and that it was excited by early adoption.